Kenji, a secondary school librarian, asked Claude for a home screen tile that shows a literary quotation each day. One morning the tile displayed text he found offensive, and he wants to flag it.

The tile is a widget made with Claude for Android, a beta feature on the Pro, Max, and Ultra plans, and it can be reported from its own page in the Claude app. Kenji follows three steps:

1. Open the widget's page by tapping the widget outside its buttons, or by tapping it in Artifacts.
2. Tap the menu at the top.
3. Tap "Report content."

The same menu holds "Delete widget," should he also want it gone. Deleting can't be undone.